**I called my library's verify function on a Claude Tag token and it passed. That means issuer and audience were checked too, right?**

Probably not. Most JWT libraries skip the issuer and audience checks unless you configure them, so set both explicitly for Federated agent access identity tokens.

For the issuer, require `iss` to equal `https://identity.anthropic.com/agents` exactly, with the `/agents` path included. For the audience, require `aud` to be the value registered for your gateway, cloud provider, or authorization server. A gateway registered as `https://gateway.example.com` expects that address, while AWS uses `sts.amazonaws.com`. Since `aud` is a one-element JSON array, use the library's audience option instead of comparing raw text. The audience names the destination, not your organization, so check the subject as well.